**Q: Since Claude Code's sec-default mod pins `LD_PRELOAD` and similar variables, a malicious plugin can't get code into child processes, correct?**

That overstates it. The sec-default README calls its pin on code-loading variables "a list, not a boundary." A plugin that a person installed can still start a process as that person by other roads, and variables off that list, such as `PATH` and the home variables, steer a child process too. The pin's stated purpose is narrower: it keeps an organization's hook commands and tools from being re-pointed by accident or by a careless plugin. It does not hold against a hostile one.